# The Delegate and Its Video Manager in the Zoom Video SDK on Windows

The Zoom plugin in the `anthropics/knowledge-work-plugins` repository (folder `partner-built/zoom-plugin`) includes a Video SDK skill with a Windows example of rendering video through the Canvas API, which lets the SDK draw video directly into an application window. The example splits the work between two classes. `VideoCanvasManager` creates the child windows, subscribes them to video and arranges them. `MyDelegate`, derived from `IZoomVideoSDKDelegate`, receives the SDK's callbacks and tells the manager what to do.

The delegate owns the manager. Its constructor builds it from the parent window handle and the SDK pointer, and its destructor deletes it:

```cpp
MyDelegate(HWND parentWindow, IZoomVideoSDK* sdk) {
    m_videoManager = new VideoCanvasManager(parentWindow, sdk);
}

~MyDelegate() {
    delete m_videoManager;
}
```

Remote video is driven by `onUserVideoStatusChanged`. The callback first finds the local participant through `getSessionInfo()->getMyself()`. It then walks `userList` with `GetCount()` and `GetItem(i)`, passes over the local user, and reads each remaining user's status from `user->GetVideoPipe()->getVideoStatus()`. A user whose `status.isOn` is true is handed to `SubscribeToUser(user)`; any other user is handed to `UnsubscribeFromUser(user)`.

Two callbacks handle departures. When participants leave, every user in the list is unsubscribed one at a time. When the session itself is left, a single call clears all video subscriptions:

```cpp
void onUserLeave(IZoomVideoSDKUserHelper* helper,
                 IVideoSDKVector<IZoomVideoSDKUser*>* userList) override {
    for (int i = 0; i < userList->GetCount(); i++) {
        m_videoManager->UnsubscribeFromUser(userList->GetItem(i));
    }
}

void onSessionLeave() override {
    m_videoManager->UnsubscribeAll();
}
```